**I'd rather have a retry fail loudly than quietly pay full price. Can fallback credit do that?**

Use the `strict` redemption mode. Fallback credit (beta) spares a retry of a refused Claude request from paying to cache the conversation twice, and `strict` rejects the retry when a check on its token goes wrong. The failures look like this:

- When a token check fails, you get a 400 error and nothing is billed.
- When redemption is unavailable, you get a 529 error.
- When the token must continue the refused response and your retry doesn't, you get a 400 error.
- When you continue the response and its token fails, you get a 400 error.

The other mode, `best_effort`, serves the first two cases at the normal price.